**For Claude on Amazon Bedrock, do I request EFS from Anthropic the same way our Google Cloud team did?**

No, the two platforms use different channels for Enterprise Frontier Safeguards (EFS), the beta Zero Data Retention offering for eligible organizations using Claude's most capable models. On Amazon Bedrock, access comes through AWS. On Claude Models on Google Cloud (Google managed), access comes through your Anthropic account team, which is the route that applies to your colleagues.

One exception covers both platforms: for an organization that has a Business Associate Agreement (BAA) with Anthropic, EFS is not currently available on either Amazon Bedrock or Claude Models on Google Cloud (Google managed).